**We rolled our Managed Agents agent back from v2 to v1. I assume v2 is gone now and my PM has to rebuild her changes from scratch?**

It is still there. Managed Agents keeps agent versions on the server, and rolling back only means callers pass `version: 1` again when they create sessions. Nothing about that removes version 2.

That gives your PM two useful options. She can keep working on the v2 prompt while production stays pinned to v1, so customers are unaffected. Or your team can send a small slice of traffic to v2 as a canary, meaning a limited trial on real requests, while everything else continues on v1. Each session picks its version through the `agent` argument of `sessions.create`.